A Foundry organization is linked by the Anthropic account team when a company's own customers use Claude through its product on Claude in Microsoft Foundry. That company should leave the Azure subscription unlinked in the Verification Portal, where cloud accounts are normally linked to an Anthropic organization by the customer. The account team's link takes the place of the self-service steps.